Winners chosen on a given set of eval cases look better on those cases than they will elsewhere, because selections made on the data that chose them overstate the win. A team lowering the cost of a Claude app should therefore report its headline from confirm runs registered in advance and plan for a smaller score on held-out data than on train data. The split used for round-by-round picking, even one named "test", is properly called the selection set and is distinct from the holdout.